A rejected token doesn't always send you back to the browser. Claude Code can respond to a `401 Unauthorized` from a Model Context Protocol (MCP) server by renewing the token itself and retrying the request. The server is shown in `/mcp` as needing authentication if it refuses the retry as well. This renew-and-retry path applies when the OAuth login that Claude Code stored for the server has a refresh token.